Volunteers at a grant-writing nonprofit keep hitting their team's monthly token allowance early. The in-house tool that enforces the allowance reads Claude's live responses and adds every token count that it sees to a running sum, which can count the same tokens more than once.

In a streamed Claude Messages API response, the `message_delta` event reports top-level changes to the final `Message`, and the token counts in its `usage` field are cumulative. Each figure is a total so far, not an increment since the previous event. A stream contains one or more `message_delta` events, so summing them inflates the result whenever there are several.

The fix is to overwrite instead of add: within one stream, replace the stored counts at each `message_delta`, and charge the team the last values received before `message_stop`.